"RuntimeError: The test run was stopped." is the whole message that a library catalog system's agent passes to Claude, with no hint of which package it concerns. The agent is a Python loop for async tools on the Claude Messages API, which runs slow calls in the background. The fix is to keep an identifying input with each running call's `tool_use_id`, so that the name is at hand if the call fails or the loop stops it:

```python
packages: dict[str, str] = {}

# when the call starts
packages[tool_use_id] = package

# when the call's future is done and holds an error
package = packages.pop(tool_use_id)
result = {
    "type": "tool_result",
    "tool_use_id": tool_use_id,
    "content": f"{package}: {type(error).__name__}: {error}",
    "status": "failed",
}
```

The failed `tool_result` now opens with the package's name.